**Which workspaces belong to a telemetry destination? (TypeScript SDK)**

Finding the workspaces attached to one of an organization's telemetry destinations requires that destination's ID, which goes into GET /v1/organizations/telemetry_destinations/{destination_id}/workspaces. The workspaces come back in a `TelemetryDestinationWorkspacesPageCursor`. The Anthropic TypeScript SDK places this request on a `workspaces` sub-resource nested under telemetry destinations, making the full method name `client.organization.telemetryDestinations.workspaces.list`.

```ts
const attached = await client.organization.telemetryDestinations.workspaces.list(
  destinationID,
  { ...params },
);
```